A localization engineer is building a phrase panel for Claude Code. She wants to track the text as it's typed, for a character count, and add the phrase to her list only when the user hits Enter.

In a Claude Code mod, a plugin whose JavaScript draws its own interface, the `Input` element has one callback for each job. It calls `onInput(value)` on every change, and `onSubmit(value)` with the field's text when the user presses Enter:

```javascript
Input({
  key: 'phrase',
  label: 'Phrase',
  value: '',
  onInput: (value) => {
    length = value.length
    $.ui.invalidate('ui.render')
  },
  onSubmit: async (value) => {
    phrases = [...phrases, value]
    $.ui.invalidate('ui.render')
  },
})
```

Every `Input` needs a `key`. The field keeps the user's text across redraws as long as the hook passes the same `value` each time. Submitting doesn't start a turn unless the callback calls `$.prompt.submit`.